**What does Claude Cowork give me that a chat window doesn't?**

Agency, according to Anthropic's guide on deploying Claude across an organization, which names that as the difference between the two. In Claude Cowork, the user does not re-explain things like brand voice, a data schema or an approval process on every turn, because Claude holds that context across the whole task. The guide also describes Claude moving between the spreadsheet, the slides and the memo the way a colleague would, so a piece of work that spans several files is handled as one task.